The repository's deployment guide for Claude for commerce is the reference to open when moving a shopping or merchant agent onto a platform. The open-source blueprint has three runtime paths: the Messages API, the Claude Agent SDK, and Claude Managed Agents. For these paths, the guide points out where the platform gets selected and which model ID format each expects. It is part of the GitHub repository at https://github.com/anthropics/commerce-agents, together with the agent code.